Omar's team added a hook that runs when a Claude Code session starts. Some mornings his first prompt just sits there, and he cannot tell whether Claude is thinking or the hook is stuck. His habit was to kill the terminal and try again.

Claude Code 2.1.271 (September 14, 2026) improved hook feedback for moments like this. While a SessionStart, UserPromptSubmit, PreToolUse or SessionEnd hook runs, the spinner says so and shows the elapsed time. Omar can read the spinner to see that a hook is the cause and how long it has taken.

The release also let Esc cancel a prompt that is waiting on a SessionStart hook, so he can press Esc instead of closing the terminal. That cancel was added for SessionStart waits specifically, while the spinner message covers all four hook types.